`marketing-monday`, a skill in Anthropic's Small Business plugin, is described as "the growth twin of the Monday brief." It chains two other skills: `growth-pulse`, which checks whether the growth engine is working, and `review-reputation`, which gathers what customers are saying. It then adds a web-native competitor scan, meaning research on public web sources. The three parts feed one merged brief, and the instructions state that the result "is not three reports stapled together."